Starting February 16, 2027, the server keeps reviewing auto mode actions for Claude Code sessions on the Anthropic API even if experimental betas are disabled. Auto mode is the permission mode in which a classifier checks actions such as shell commands and network requests. The rule covers direct connections as well as ones routed through `ANTHROPIC_BASE_URL`, and the setting that no longer switches the checks off there is `CLAUDE_CODE_DISABLE_EXPERIMENTAL_BETAS=1`.